**Q: Which Zoom sample repos does the Claude Zoom plugin recommend for OAuth?**

Four of them. The oauth skill of the Zoom plugin for Claude (`partner-built/zoom-plugin` in the `anthropics/knowledge-work-plugins` GitHub repository) names these official Zoom sample repositories as places to find OAuth implementation details:

- `zoom/oauth-sample-app`: https://github.com/zoom/oauth-sample-app
- `zoom/server-to-server-oauth-token`: https://github.com/zoom/server-to-server-oauth-token
- `zoom/server-to-server-oauth-starter-api`: https://github.com/zoom/server-to-server-oauth-starter-api
- `zoom/user-level-oauth-starter`: https://github.com/zoom/user-level-oauth-starter

The list appears under the heading "Official sample repositories" in the skill's PKCE example file, `skills/oauth/examples/pkce-implementation.md`. All four repositories sit under the `zoom` organization on GitHub, separate from the repository that hosts the plugin.